If your PHP code catches `APIConnectionException` from a Claude API call, the cause may be your own middleware, the code that the Anthropic PHP SDK runs around each HTTP request. Most exceptions raised in middleware arrive unchanged, but one type is treated as a connection error and shows up as `APIConnectionException` in place of the original. That type is any exception implementing the PSR-18 `ClientExceptionInterface`. When middleware can throw one, write the `catch` block for `Anthropic\Core\Exceptions\APIConnectionException`.